Two dates often compete to set the deadline for objecting to a subpoena: the compliance date, and the date falling a fixed number of days after service. The earlier one often governs, according to `/subpoena-triage`, a skill in the litigation-legal plugin of Anthropic's claude-for-legal repository. It puts the word EARLIER in capitals in Step 0, where Claude is directed to identify objection deadlines under the forum's rule and verify that the rule is current.